# Code Review: Agent SDK Options That Drop the Shared Skills

A TypeScript service built on the Agent SDK sets these two options. The author wants the agent to use the skills, commands, subagents, and CLAUDE.md kept in `../team-kit`.

```typescript
additionalDirectories: ["../team-kit"],
settingSources: ["local"],
```

**On `additionalDirectories`.** This line is right. The option has the same name as the `permissions.additionalDirectories` settings key, but the SDK hands each entry to Claude Code as `--add-dir`. The directory therefore behaves like a flag-added one and gets the same configuration exceptions. The Python SDK does the same through its `add_dirs` option.

**On `settingSources`.** This line defeats the goal. Skills, commands, and subagents from a flag-added directory load through the `project` setting source, and this list excludes it. Add `project` back. The CLI equivalent, `--setting-sources`, has the same effect when it leaves `project` out. Bare mode is a related trap: it skips the commands and subagents from such directories.

**On CLAUDE.md.** Nothing here loads it. Claude Code reads CLAUDE.md files, `.claude/rules/`, and `CLAUDE.local.md` from an added directory only when `CLAUDE_CODE_ADDITIONAL_DIRECTORIES_CLAUDE_MD=1` is set. `CLAUDE.local.md` also needs the `local` setting source, which is on by default and which this list keeps.

**On expectations.** Even after these fixes, `../team-kit` mainly grants read and edit access to files. Claude Code does not discover most `.claude/` configuration there, so the service should not treat the folder as a full configuration root.